An experiment can grow in three directions when a scientist asks Claude for a bolder version. It can aim straight at the bigger outcome behind the work, it can be carried out as thoroughly as the world's best person would manage, or it can import methods from other fields that open new possibilities. AI Fluency for Scientists, a beta course on Claude Academy, labels these directions altitude, depth and range, in that order.